The session viewer, the `usage` totals and OpenTelemetry tracing are three ways to observe a session in Claude Managed Agents (beta). The session viewer in the Claude Console shows what the agent did and requires no code. The session's `usage` totals, named `Usage` in the C# and Go SDKs, report what that work consumed. OpenTelemetry tracing, once set up, delivers the session's turns, model requests and tool uses to your observability platform.